**A security firm wants to use its Anthropic program access via our platform. Are user profiles optional here?** They mentioned the Cyber Verification Program, and we've never created a profile for anyone.

**Answer:** They are required in this case. Requests for end customers who use an Anthropic program through your platform, with the Cyber Verification Program as one example, need a user profile. That is the Claude Platform record that lets Anthropic distinguish this firm's requests from yours and from your other customers'.

Keep ownership straight as well. The firm's approval for the program belongs to the firm, not to your platform, even though its requests arrive under your organization.